Moving a documentary-research assistant from Opus to a Fable model is on the roadmap, and a Mythos model is under evaluation as well. The product relies on asking Claude to condense interview-prep chats between projects, and the lead engineer needs to know that this survives the switch.

That capability is on-demand compaction, a beta feature of the Claude API: a request with `"compaction": {"type": "summarize"}` and the `compact-2026-09-04` header returns a summary to continue from. Seven models across the two families support it.

| Family | Supported model IDs |
|---|---|
| Fable | `claude-fable-5`, `claude-fable-5-1`, `claude-fable-5-2` |
| Mythos | `claude-mythos-preview`, `claude-mythos-5`, `claude-mythos-5-1`, `claude-mythos-5-2` |

The summarization call runs on whichever model the request names. Support can also be checked through the Models API by sending the beta header and reading that model's `capabilities.compaction`.